`BetaAutoResumeMiddleware` cannot be combined with `BetaRefusalFallbackMiddleware` in the Anthropic Ruby SDK. The first is the beta middleware that sends further requests to finish a turn that stopped early. To handle refusals while using it, use the `fallbacks` request param, where that param is available. Fallbacks are not tried once a turn resumes.